**Drawing the request path for a design review**

Noor, a solutions architect at an energy company, is sketching how Claude's Slack requests would reach four kinds of backend. She knows Anthropic signs a short-lived identity token, and she needs to show what happens to it next.

In Claude Tag's Federated agent access, the step depends on the connection type:

| Connection | What happens to the identity token |
| :- | :- |
| Gateway | The gateway verifies it directly. |
| AWS role | AWS exchanges it for a short-lived cloud credential. |
| Google Cloud identity | Google Cloud exchanges it for a short-lived cloud credential. |
| Authorization server | Your server exchanges it for an access token. |

Agent Proxy, which matched the request from Claude's sandbox to the connection, then attaches the result to Claude's request and forwards it. AWS differs in one detail: Agent Proxy signs the request with the credential.